**Prompt, thinking, answer: which costs most on Claude Opus 5.5?**

*My answers are short, about 500 tokens, so surely my 2,000-token prompt drives the cost?*

Not once thinking is substantial. Claude Opus 5.5 costs $4 per million input tokens and $20 per million output tokens in USD, and thinking is billed as output. Suppose it thinks for 3,000 tokens:

- Prompt: 2,000 input tokens, $0.008
- Thinking: 3,000 output tokens, $0.06
- Answer: 500 output tokens, $0.01

The request totals $0.078. Thinking is the largest part, and your prompt is the smallest.

The thinking shows up again if the conversation continues. On the next turn, those 3,000 tokens return as input, together with the prompt and the answer.